Binder Gauntlet's PD-L1 back-test, published in Anthropic's life-sciences repository, included two antibody-format negatives: one single domain of caplacizumab, which scored 0.01, and the single-chain Fv brolucizumab, which scored 0.15, on the three-program mean of ipSAE interface confidence. Both scored like the other negatives, so antibody format alone did not produce false positives. Protenix, taken on its own, was the noisiest of the three programs on negatives, with best seeds of 0.44, 0.42 and 0.33. The back-tests page therefore credits the clean separation to the mean of fast ESMFold2, full ESMFold2 and Protenix, not to any single program.